A property manager's tech lead runs one Claude-powered agent in two places: a number tenants call and a message window on the website. He has been chasing one speed target for both and is unsure it fits either.

The Claude Cookbook on latency optimization picks a metric for each product, using a fictional insurer with the same split. A conversational voice agent on a phone line optimizes for time to first token (TTFT), how long it takes to see any response from the model, because the caller sits in silence until the agent responds. A chat agent optimizes for time to last token (TTLT), how long the entire final response takes. The app can show that the agent is working, and the user expects a full result, so a slightly longer wait is acceptable. The right targets depend on his own product, users and tolerance for errors.